When a pull request to the Anthropic SDK for Rust adds a public name, parameter or option without listing it in the PR description, the reviewer reports the omission as "Important". Breaking a rule in the repository's `CLAUDE.md` gets the same label, and that report has to include a quotation of the rule. Both instructions come from REVIEW.md, the code-review file in the anthropic-sdk-rust repository on GitHub.